Members of a coworking space ask its chat assistant about parking and printers, and only some go on to reserve a meeting room. The booking system runs as an MCP server. Adding its toolset to `tools` at that moment invalidates the prompt cache for the whole conversation, because `tools` comes first in the cached prefix.

The Claude API can bring in an MCP connector server partway through a conversation, in beta, with no edit to `tools`. The request needs two beta headers: `inline-tools-2026-09-15`, and one `mcp-client` header, either `mcp-client-2026-09-15` or `mcp-client-2026-11-21`. Never send both `mcp-client` versions, and check that your platform accepts the one you choose. In the Python SDK with Claude Opus 5.6:

```python
betas=["inline-tools-2026-09-15", "mcp-client-2026-11-21"]
```

The server is then listed in `mcp_servers`, and an appended system message offers its `mcp_toolset` through a `tool_addition` block.